**`file_id` in Agent Skills responses**

A `file_id` is the identifier that the Claude Messages API returns for each file an Agent Skill creates. Agent Skills are folders of instructions, scripts and resources that run through the code execution tool. When one of them produces an Excel, PowerPoint, PDF or Word document during code execution, the response carries one `file_id` per created file. The identifier only points to the document. To obtain the actual content, your application must pass that `file_id` to the Files API and download the file.